**Checklist for non-blocking subagents with Claude Fable 5.1?**

*New to multi-agent setups. What has to be in my harness so the main agent isn't stuck while its helpers work?*

Your harness needs three things so that a Claude Fable 5.1 lead agent, the one that delegates, can keep working:

1. The tool that launches a subagent returns right away.
2. When a subagent's result is ready, you deliver it to the lead in a later `user` message.
3. The lead has another, separate tool that it can call when it wants to wait for a result.

Together these let the lead in a coding agent carry on during delegation and still pause when it chooses to.